Project reporting in the Claude Enterprise Analytics API has used two endpoints since November 30, 2026. The classic project usage endpoint reports classic projects only. The new projects experience, in beta for Claude Enterprise organizations at that date, had its daily usage reported at a separate path:

```
GET /v1/organizations/analytics/projects
```